**/pipeline-review**

`/pipeline-review` is a skill in the Sales plugin for Claude Cowork. It scores account health, drawing on four inputs: usage, tickets, NPS and the success plan. It is one of the plugin's 8 skills and sits alongside `/call-summary`, which does a different job, clustering a folder of call transcripts into themes with counts and quotes.